The `material-contract-schedule` skill in the corporate-legal plugin (GitHub repository anthropics/claude-for-legal) builds the Material Contracts disclosure schedule for a purchase agreement, and it lists two handoffs. Its input comes from `diligence-issue-extraction`, which supplies contract-level findings. Its consent items, the scheduled contracts that require consent, are passed to `closing-checklist`, where they go on the checklist.